Pattern A, the API-only deterministic backend, is one of the chaining patterns in the "APIs vs MCP Routing" guide of the partner-built Zoom plugin for Claude. It chains three plugin skills in order:

1. `zoom-oauth` for app auth and token lifecycle.
2. `zoom-rest-api` for create/read/update/reporting endpoints.
3. `zoom-webhooks` for async event processing, if needed.